A token sits in a developer's clipboard at a mobile puzzle-game company. It is for Linear, where her crash-report agent will file issues, and she has two questions: at which step does it start to count, and how will she learn that it works?

In Claude Managed Agents onboarding, both answers point to session setup. A session is a single run of the hosted agent. The credential binds in the `sessions.create()` call, so that is where it takes effect. A smoke test, a quick trial, then exercises it, so the token is actually used during setup.

The earlier steps did not take the token. While the agent was being configured, the Linear MCP suggestion only flagged that a Linear API token would be needed at kickoff. Collection happens once, at session setup.